If a connector has been enabled and its Connector Request approved while the Connector Request Block on that directory connector could not be removed, Anthropic's beta Connector Request Blocks API reports HTTP status 503. To finish, the caller either repeats the request or deletes the block, which this endpoint does:

```
DELETE /v1/organizations/connector_request_blocks/{directory_connector_id}
```

The error code for this situation is `block_not_removed`, and its details object is `BetaBlockNotRemovedErrorDetails`.